**Offering MCP events without authentication**

A server with no authentication can still publish events over the Model Context Protocol, and it can go as far as accepting all subscription requests, since the subscription policy is its own choice. The restriction lies in delivery. Clients of such a server can poll for events or receive them on a push stream where the server offers those modes, while webhook callbacks are ruled out. These terms for unauthenticated servers are set by SEP-3415, the Events extension proposal created on 2026-10-05.